A warehouse robotics team has Claude issue pick orders through tools the team wrote itself. Arguments sometimes arrive in the wrong shape, and slow robot jobs hold everything up. The team's account is a CMEK organization, and it planned to use a Claude Mythos model.

For the argument shapes, the fit is strict tool use, listed together with structured outputs. Both are GA on the Claude API, Claude Platform on AWS, Amazon Bedrock, Vertex AI and Microsoft Foundry, with one exception that applies here: they are not available for Claude Fable or Claude Mythos models in a CMEK organization. The team needs a model outside those two families for this step.

For the slow jobs, async tools are GA on the same five platforms. They apply to custom tools only, which covers the team's pick-order tools, and the chosen model should be checked against the models that support them.